**Q: I assumed usage credits were bundled into what I already pay for Claude Max. Why is there an extra line on my bill, and how is it priced?**

Usage credits aren't part of the subscription fee. On paid Claude plans (Pro, Max, and Ultra), they cover what you use beyond the plan's included limits, and they are charged separately from the subscription, so they appear as additional charges on your bill. The usage they cover is billed at standard API rates, which are listed at claude.com/pricing#api. Prices and plans are subject to change at Anthropic's discretion. If you want to cap the extra cost, set a monthly spend limit with "Adjust limit" in Settings > Usage.